**A clean stream for the second `query()`**

For a follow-up prompt on one `ClaudeSDKClient` to start with a clean message stream, the previous reply is consumed completely first, up to and including the message that terminates it.

```python
await tm_agent.query(BOOTSTRAP_PROMPT)
async for msg in tm_agent.receive_response():
    ...  # runs through the terminating ResultMessage
await tm_agent.query(INTERVIEW_PROMPT)
```

The Claude Cookbook vulnerability detection agent, a Python Claude Agent SDK recipe published April 22, 2026, follows this order between its bootstrap and interview turns. The terminating message is `ResultMessage`, and the method being drained is `receive_response()`.